A `schema_enforcement_failed` stop gets the same treatment as a refusal in an eval of a Claude API application, provided the app does not recover from it. The harness regards it as a graded outcome rather than an error and records it as a metric of its own, so these cases are not summed with zeros caused by a lack of capability. One firm rule applies to whatever partial output the stopped response contains: it is never scored as a pass.